**When Claude summarizes a chat for compaction, should I ask for a nice readable recap like meeting notes?**

The Claude Cookbook's "Session memory compaction" recipe (January 2026), which uses `claude-sonnet-4-6`, aims elsewhere. Its `SESSION_MEMORY_PROMPT` requests a structured summary that keeps everything needed to carry on the work seamlessly, and it puts the assistant's ability to continue ahead of how pleasant the text is for a person to read. The prompt opens like this:

```
Compress the conversation into a structured summary
that preserves all information needed to continue work seamlessly. Optimize for the assistant's
ability to continue working, not human readability.
```

The summary's reader is the assistant picking the task back up after compaction.